**Design note: a task tree for a TypeScript Agent SDK dashboard**

The dashboard draws a session's tasks as a tree, built from `task_started` messages (`SDKTaskStartedMessage`). Four optional fields decide what is drawn.

**Filtering.** Tasks with `ambient: true` stay out of activity indicators. The flag (Agent SDK v0.3.247 or later) marks tasks outside the session's work, such as those Claude Code runs for its own operation. Live-update watchers count as ambient even when the user requested them.

**Nesting.** `parent_task_id` (Agent SDK v0.3.292 or later) contains the `task_id` of the subagent that launched the task, and Claude Code sets it on subagent, Bash and Monitor tasks. It is absent in three situations: the main thread launched the task, Claude Code no longer tracks the parent, or the launcher was a teammate or an agent inside a workflow. A parent may be a foreground task or one that has ended, so an ID the dashboard does not recognize is handled as no parent, and the task goes at the root.

**Depth label.** `spawn_depth` (Agent SDK v0.3.238 or later) exists only on `"local_agent"` tasks, meaning subagents. Depth `1` is a subagent spawned by the main thread, depth `2` is one spawned by a depth `1` subagent, and the count continues. Bash rows therefore have no depth label.

**Foreground marker.** `is_backgrounded` (also v0.3.238 or later) appears on `"local_agent"` and `"local_bash"` tasks. A row with `false` is a foreground task, and the tool call that started it is blocked until the task finishes or moves to the background. A row with `true` runs in the background, as every resumed subagent does. The marker must be refreshed from `task_updated` messages, because that is how Claude Code reports a move to the background. It does not repeat `task_started`.